To send Claude a piece of data from an MCP server along with your message in Claude Code, pick it from the same menu that shows your files. The server's resources appear there next to those files, and choosing one makes Claude Code attach it. A workshop agenda exposed as a resource is one example. The character that brings up this menu is `@`.